Workload Identity Federation (WIF) for the Claude API does not depend on SPIRE being installed in a Kubernetes cluster. SPIRE is the open-source reference implementation of SPIFFE, the CNCF workload identity standard, and it issues identities as signed JSON Web Tokens called JWT-SVIDs. Where SPIRE is absent, WIF can instead use the cluster's native projected service-account tokens. That Kubernetes route to the Claude API is for self-managed clusters.